A shift supervisor skims a diagnosis, sends a technician after the top suspect, and only then realizes the write-up never said how to fix it. Nothing on the page had looked incomplete.

To prevent this, the breakdown-diagnosis skill in Anthropic's Claude for Manufacturing plugin writes every candidate cause, including the leading one, under the same three sub-headings in this order: Evidence / First check / Expected fix and repair path. When a candidate's expected fix is missing, the heading shows up empty, which a reader can see. The skill gives the background for the rule: a rerun found the leading candidate silently lacking an expected fix while candidate 2 had one, and a fixed shape is what stops that. The supervisor would have seen the gap before sending anyone.